**Claude Sonnet 4.6 works for us in `us-east5`. If I stand up a second deployment in `europe-west1`, the same model will be there, correct?**

Verify that before you deploy. Claude Models on Google Cloud (Google managed) offers different Claude models in different regions, so finding Claude Sonnet 4.6 in one region doesn't establish that another region has it.

There are two places to look. One is Google Cloud's Model Garden, where you search for "Claude". The other is Google Cloud's "Anthropic Claude models on Agent Platform" page. Either shows which models a region offers. Both of the values you mention select regional endpoints, which serve Claude Sonnet 4.6 and earlier models only.